**Reading and changing an organization's Compliance Settings**

An organization that wants to change its Compliance Settings through the Claude API beta sends a `POST` request, the operation known as Update Compliance Settings:

```
POST /v1/organizations/compliance_settings
```

Viewing the settings without changing them uses the same address with `GET`. The beta reference calls that retrieval Get Compliance Settings:

```
GET /v1/organizations/compliance_settings
```